Even with auto mode on, a Claude Code tool call may still need a permission prompt, which is a pause for the user's approval. To have every such remaining call denied, a user pairs auto mode with one setting that turns a wait for approval into a denial while the turn continues. That setting, available from Claude Code 2.1.319, is `permissions.denyInsteadOfPrompting`, set to `true`.